**Q: For a dashboard I need a Claude workspace's full set of limits, with a flag showing which ones were customized. One call or two?**

One call does it. Pass `include_inherited=true` to the workspace endpoint of the Rate Limits API. By default that endpoint returns only overrides, the limits stored on the workspace itself. The parameter adds the values that the workspace inherits from its organization.

For the flag, read `source`, which accompanies every limit value on the workspace endpoint and says where `value` comes from:

- `{"type": "workspace"}` marks an override stored on the workspace.
- `{"type": "organization"}` marks a value inherited from the organization.

Leave the parameter off and `source.type` is always `workspace`, because inherited values are absent. The call needs Admin API credentials; a workspace key won't work.